**What do `endpoint_timeout`, `endpoint_error`, and `internal_error` mean in Inference hooks Activity Feed records?**

They are the reasons a request proceeded without inspection because no verdict could be obtained from your AI security server:

- `endpoint_timeout`: the call to your server timed out.
- `endpoint_error`: any other problem calling your server.
- `internal_error`: a failure on Anthropic's side.

Inference hooks (Claude Enterprise) write these records to the Activity Feed only while **Enforce verdicts** is on and **Mode** is **Allow the request**. Under **Block the request** or **Shadow mode**, failed requests aren't recorded individually, so in those modes the absence of such records doesn't show that every call succeeded.